**Most of our apps already ship with their own AI features. Did Cyera have a reason for putting Claude in the middle instead of relying on those?**

Yes, and Steve Klementowski, Cyera's VP of AI, stated it in terms of reach. He allowed that AI built into a tool is sometimes good for working in that one tool. Cyera, however, had connected 40 tools to Claude and had built four or five homegrown MCP servers. In his view that arrangement is tough to replicate with AI that lives inside individual products. His explanation was short: "You can only create so many central focal points."